**Q: C# SDK, Google Cloud package. When did it go to v1 endpoints?**

On 2026-10-20, in version 0.3.0. That release of Anthropic.GoogleCloud, the Google Cloud package of the Anthropic C# SDK, switched the Google Cloud integration over to the v1 endpoints. The release notes recorded the switch as a feature in the `google-cloud` area and listed no breaking changes for 0.3.0. Keep it separate from the package's own 1.0.0 version number: the move to v1 endpoints arrived in 0.3.0, one day before 1.0.0 was released on 2026-10-21 with support for API version 2026-10-21.